`id` on a project tag key object, for example `tkey_011CApj74oBi3YEPAowfXi4W`, is what you send to add a value to that tag key's list. The object's `key` field, for example `cost_code`, has a different use: it is the name you send to set or remove a claude.ai project's tags. Both fields come back when you list tag keys in the Claude Enterprise project tags beta.